Claude may stop requesting confirmation from one member while it keeps asking that member's colleagues about the same Microsoft 365 action. On Team and Enterprise plans this can happen when an admin has set one of the 11 limited write tools to Always allow and the limit on that tool ends. Colleagues who never picked the option get prompts by default, except in "Automatically approve" mode. The member who is no longer asked had selected Always allow for that Microsoft 365 connector tool in the past, and that selection can apply immediately.